Webhook failures are the cases where Inference hooks get no usable verdict from the AI security server. The category covers timeouts, any status other than 200 (redirects among them), response bodies that are unparseable or oversized, and endpoints that can't be reached. None of these is ever converted into a deny. The organization's failure handling setting takes over and either blocks the affected request or file, or lets it proceed uninspected. Only Claude Enterprise organizations have Inference hooks.